**So the point of the Hive plugin is that I can stay in Claude and not jump over to Hive for every update, right?**

Yes, that matches how the Claude marketplace listing describes it. The Hive plugin for Claude, which connects Claude to a Hive workspace, is meant for three kinds of use: answering questions about current work, creating or updating records, and moving workflows forward. The listing closes that description with the words "without switching tools". A typical session might begin with a question about where a project stands, continue with an update to one of its records, and then advance the related workflow, all from the conversation with Claude.